**Claude ticked "I agree" and submitted the form, and my approver never heard about it. SDK bug?**

*We use the beta browser toolset in the Python SDK, with a `confirm` callback that prompts for scripts and uploads.*

That is expected behavior. Accepting terms, buying something, and sending a message have no dedicated member (the toolset's word for an action Claude can call). Claude does them with `left_click`, `type`, and other ordinary members, so a name check in `confirm` can't tell a checkout click from a menu click. The same holds in the TypeScript SDK.

To put a person in front of those steps, ask about the ordinary members too:

```python
GATED = {"javascript_exec", "file_upload", "left_click", "type"}

def confirm(context):
    if context.member not in GATED:
        return True
    return ask_reviewer(context)  # your own prompt, returning a bool
```